User input in the Python Agent SDK always has `content`, typed `str | list[ContentBlock]`. When such a message is a tool result response, `parent_tool_use_id` gives the tool use ID, and any tool result data sits in the `tool_use_result` dict exactly as the Claude Code CLI produced it. A `uuid` identifier and an `origin` value (available from SDK 0.2.137) can also be present. All four optional fields are `None` by default. The dataclass with this shape is `UserMessage`.

```python
if isinstance(message, UserMessage) and message.tool_use_result is not None:
    print(message.parent_tool_use_id, message.tool_use_result)
```